**Where an agent's skills, commands, and memory come from**

Developers who already keep skills, commands, and memory for Claude Code will find that an agent built on the Claude Agent SDK picks them up automatically, just as Claude Code does. To be loaded in this way, they sit in one of two locations: `~/.claude/`, or the `.claude/` directory that belongs to the project.